Files uploaded through the Claude Files API are persistent. A file remains stored until one of two things happens: it is deleted, or it reaches its expiry. The expiry is optional, so a file uploaded without one stays until it is deleted. While the file persists, Messages API requests can keep referring to it by its `file_id`, the identifier assigned at upload.